A fresh access request in AWS fixes two of the problems that can interrupt Amazon Bedrock zero data retention (ZDR) setup for your customers at the Verification Portal linking stage. One is an expired 10-minute window. The other is an AWS account tied to a different organization that contains your user profiles, where you sign in to that organization on the retry. Two problems need your Anthropic account team instead: terms missing from the portal, and an account tied to a different organization that doesn't contain your user profiles.